A week after closing, a general counsel learns that a key vendor's agreement lets the vendor walk away if the company changes owners. She wonders how many similar agreements are buried in the pile and whether any clock is ticking.

One may be. A change of control clause may already have triggered on the close date, so the counterparty's right to terminate could be running right now. For that reason the integration-management skill in Anthropic's claude-for-legal corporate-legal plugin tells Claude to show Tier 3, the change of control contracts, separately and prominently in its `--contracts` output.

Tier 3 covers contracts where the counterparty has a termination or consent right triggered by the close. The tier summary carries this line: "ACTION REQUIRED: contact counterparty immediately — CoC may already be triggered".